A bakery chain's kitchen assistant looks up oven timings in a shared set of notes that no single shop should change. The developer runs it on Claude Managed Agents (beta) with a self-hosted sandbox and attaches the notes as a memory store with `read_only` access. Then a custom tool that she serves from the sandbox tidies whitespace and rewrites one of the files on disk. Did the protection fail?

It worked as designed. `read_only` protects the store that Anthropic hosts from upload, so the shared timings are intact. The local copy in the sandbox has no such protection. Custom tools and MCP servers served from the sandbox run with the permissions of the worker, her process that executes tool calls, so they can change local files. Commands that the agent runs through the `bash` tool can change them too.